`.worktreeinclude` is a file at the repo root that tells Claude Code which gitignored files to copy into every worktree it creates. It uses the same syntax as `.gitignore`. The file is needed because a worktree is a fresh checkout, so gitignored files such as `.env` are missing from it. Example contents:

```text
.env
.env.local
config/dev-credentials.json
```

List only small files. Adding `node_modules` would produce a full copy of that directory for each worktree.